`docker compose up --build -d` applies a restored idle cleanup limit on a Docker Compose deployment of self-hosted Claude Managed Agents. Idle cleanup deletes a session's `/workspace` files after a set idle time, and its limit is `CMA_SANDBOX_WORKSPACE_KEEP` in `.env`. The command also stops running sandboxes. After editing `.env`, therefore, wait until no session is running, and then run it in the running release's Compose directory:

```bash
docker compose up --build -d
```